**A malformed date reaches the calendar tool: crash or report?**

Report it. When application code executes a tool for Claude through the Claude API and the tool raises an error, the error message belongs in the conversation, not in a stack trace that stops the process. The same applies when a calendar service rejects an oversized invite list. In a hand-written agentic loop, meaning code that runs the requested tools and returns their results, the message goes back in an ordinary `tool_result` block. The field that labels that block as a failure is `is_error`, set to `true` (`True` in Python).

```python
tool_results.append(
    {
        "type": "tool_result",
        "tool_use_id": block.id,
        "content": str(exc),
        "is_error": True,
    }
)
```